Some edits apply almost everywhere but not quite: a company name shortens to "Acme" yet must remain "Acme Inc." in legal sections, or prices move from Euros to USD while historical figures stay as they were. The Claude app can handle such exceptions because Claude takes context into account when it replaces text. A mixed set of PowerPoint, Excel, PDF and Word files gets revised together in a single pass with formatting intact. This is batch editing through Claude's file creation.